**Q: Zoom Phone common area activation codes: which scopes to generate them and to list them?**

Generating and listing use different scopes, according to the granular OAuth scopes reference in the partner-built Zoom plugin for Claude (anthropics/knowledge-work-plugins), a file that pairs each Zoom endpoint with its OAuth permission strings. "Generate activation codes for common areas" uses `phone:write:common_area:admin` or `phone:write:common_area:master`. That is the same scope pair that "Add a common area" uses, so creating a common area and generating codes fall under one write scope. "List activation codes" has a read scope of its own: `phone:read:list_common_area_activation_codes:admin` or `phone:read:list_common_area_activation_codes:master`.